Under the platform-analytics rules in Anthropic's Claude for Financial Advisors plugin (partials/rules/platform-analytics.md), a model or fund idea surfaced by a connected platform counts as the platform's option. Claude is told to present it as something the platform is offering and to attribute it to the platform. It is never to be put forward as Claude's own recommendation. In this plugin generally, the advisor exercises judgment and makes the recommendation.